An Enterprise Admin API key, placed in `ANTHROPIC_API_KEY`, authorizes calls that manage a Claude Tag Bundle's GitHub repositories through the Claude Tag API (beta, Claude Enterprise only). The `read:claude_tag` scope lets the key read the Bundle's write access and read-only lists, and `write:claude_tag` lets it change them. You also need the Bundle's ID, which has the `capp_` prefix, as in `capp_011CZkZjLP1cWxj5EtMmdgbq`. These requirements come on top of the general Claude Tag API prerequisites.